**Telling browser action calls apart in the Claude Messages API**

To work out which browser action a tool call in the Claude Messages API refers to, read its `name` field. Calls that upload files, locate elements, fill form elements or extract page text look alike in structure: each has `type: "tool_use"` (the default), an `id`, a `caller`, an `input` and `toolset_name: "browser"`. The action name, along with the input type, is what separates the four objects:

```
name: "file_upload"     BrowserFileUploadToolUseBlock
name: "find"            BrowserFindToolUseBlock
name: "form_input"      BrowserFormInputToolUseBlock
name: "get_page_text"   BrowserGetPageTextToolUseBlock
```